Large datasets can make the `gap` field time out in TRES Finance, and the fallback is `assetBalance.reconciliation`, which holds the same value and is more reliable. The `assetBalance` query also supplies `historicalBalance` and `fiatValue { value, unitPrice }`, so it is the preferred choice for enriched data. The query that accepts `endDate` and provides `gap` plus basic balance fields is `reconciliation`. This guidance comes from tres-recon-gaps, a skill in the TRES Finance plugin for Claude Code.